An old prototype of a fitness coaching app unlocks a workout-logging tool once the user pairs a watch. The code dates from an early preview, and the team reviving it wonders whether its header and block format are still the ones to use.

They are not. Earlier previews of mid-conversation tool changes had a different beta header and different block shapes, and both are deprecated. Current code sends `tool_addition` and `tool_removal` blocks in a `{"role": "system", ...}` message, with one of two beta headers:

- `inline-tools-2026-09-15`, which works by value or by reference.
- `mid-conversation-tool-changes-2026-07-01`, which works by reference and is the only choice on Bedrock Mantle and Vertex.

Supported models are Claude Opus 4.8, 5, 5.5 and 5.6; Claude Fable 5, 5.1 and 5.2; Claude Mythos 5, 5.1 and 5.2; Claude Sonnet 5.5 and 5.6; and Claude Haiku 5.5. Claude Sonnet 5 is excluded.